While tidying her team's automation, a QA engineer named Beatriz is shortening a long line in the review workflow. One flag looks decorative, and she considers deleting it. Her team reads Claude's feedback directly on each pull request and wants to keep it there.

That flag is `--comment`, and it should stay. In a Claude Code GitHub Action workflow that runs the `code-review` plugin's skill, `--comment` in the prompt is what puts the review on the pull request. Claude leaves an inline comment on each issue it finds, or one summary comment when it finds none. The `claude_args` line that names the inline comment tool also has to remain, since both lines control where the review goes:

```yaml
prompt: "/code-review:code-review --comment ${{ github.repository }}/pull/${{ github.event.pull_request.number }}"
claude_args: '--allowedTools "mcp__github_inline_comment__create_inline_comment"'
```